**Declining a prompt suggestion from a Claude Code mod**

Mods for Claude Code gained the chance to turn down a prompt suggestion before it has been generated, starting with version 2.1.348. Mods interested in toasts alone can filter out the rest by matching `place: "toast"`. The mechanism behind this is `ui.offer`, which that release changed to fire ahead of prompt suggestions too.